Keeping automatic updates on for Claude Desktop on macOS and Windows adds a network requirement for a Claude for Government agency: the Auto-updates hosts in Required egress paths have to be reachable. Where an update feed host from that group is blocked, a substitute exists, and it takes two steps. The network allows `releases.claude.com` instead, and a tenant administrator or organization owner opens the Config page and enables **Check for updates on releases.claude.com**.